A growth lead at an apparel startup lists the software his team already works in: Slack, Figma, Klaviyo and Amplitude. Before adopting a marketing add-on for Claude, he asks whether it can be linked to these or has to stand apart from them.

The Marketing plugin for Claude can be connected to outside tools via MCP (Model Context Protocol), which is the route for linking such tools to Claude. The plugin names seven examples: Slack, Canva, Figma, HubSpot, Amplitude, Ahrefs and Klaviyo. The stated purpose of connecting them is a richer workflow.

All four of his team's tools appear among those seven, so each can be connected through MCP. If the team later picks up Canva, HubSpot or Ahrefs, those are named for connection to the Marketing plugin as well.